**How to Generate Outside-Counsel Status Requests with litigation-legal**

The `/litigation-legal:oc-status` command belongs to the Litigation Counsel Plugin (`litigation-legal`) in Anthropic's claude-for-legal GitHub repository. It drafts status-request emails addressed to outside counsel (OC) and stores them under `oc-status/`. These steps cover scheduling it, running it on demand and reading the results.

**1. Register the weekly schedule.** Once scheduled, the command runs every week on Monday morning. Register it with:

```
/litigation-legal:oc-status --setup-schedule
```

The plugin's scheduled-tasks integration depends on an MCP server configured in your environment, which the plugin does not bundle.

**2. Run it on demand when needed.** You can produce drafts at any time. With no flag, the command applies its default filter:

```
/litigation-legal:oc-status
```

To draft for one matter only, pass that matter's slug, the identifier that also names its draft file:

```
/litigation-legal:oc-status --slug=[slug]
```

**3. Open the folder for the run.** Output lands in `oc-status/[YYYY-MM-DD]/`, a folder dated by day. Inside it, every matter that received a draft has its own markdown file, `[slug].md`.

**4. Read the summary.** The same folder contains `_summary.md`, which records what ran, what was skipped and the reason for each skip. If a matter you expected has no draft file, look there.

**5. Review before sending.** The plugin's README describes every output as a draft for attorney review, so a lawyer reviews and verifies each email and decides what to do with it.